# Troubleshooting: Chromium, Electron or `unshare` fails in the Claude Code sandbox on Linux

**Symptom.** On Linux or WSL2, a command that Claude Code runs in its Bash sandbox fails when it starts Chromium or Electron, launches a nested bubblewrap, or calls `unshare`.

**Cause.** Chromium's and Electron's own sandbox, an inner bubblewrap and `unshare` all need to create user namespaces. The Boolean setting `sandbox.allowNestedUserNamespaces` permits that, and its default is `false`.

**Fix.** On Claude Code v2.1.305 or later, add this to `~/.claude/settings.json` or to managed settings, the ones your organization deploys:

```json
{
  "sandbox": {
    "enabled": true,
    "allowNestedUserNamespaces": true
  }
}
```

**Before you apply it.** The key loosens Bash sandboxing, and code from a sandboxed command can end up running outside the sandbox. Once it is on, don't count on any sandbox restriction to stop a malicious command, including protected paths and `credentials.files` entries. In auto-allow mode, such a command can run with no permission prompt. Check with your organization's security team first if it has one.

**If nothing changes**, go through these checks:

1. Look at where the `true` lives. It counts only from `~/.claude/settings.json`, JSON passed with `--settings`, or managed settings. Claude Code ignores it in a project's `.claude/settings.json` or `.claude/settings.local.json`.
2. Look for a `false` elsewhere. A `false` counts from any file, by settings precedence.
3. Check the environment. When `CLAUDE_CODE_SUBPROCESS_ENV_SCRUB` is `1`, a `true` is ignored no matter where it comes from.
4. Check the tool. Rootless Podman and Buildah are stopped by the sandbox in other ways too, so list them in `sandbox.excludedCommands` instead of using this key.